Semantic search over saved reading is one of the actions available to Claude users who keep Readwise highlights and Reader documents. Four more named actions add to or rearrange the library: saving a new document, creating a new highlight, moving documents and tagging them. All five appear in the Claude marketplace description of the Readwise plugin.